Omar's reporting script at a property-management firm prints a jumble of braces where he expected a model name. The script reads the reply that arrives after one of the firm's Claude Managed Agents agents is retired, and it treats `model` as plain text.

In the example agent object returned by the beta Archive Agent endpoint of the Claude API (`POST /v1/agents/{agent_id}/archive`), `model` is an object. It holds `id`, `effort`, `inference_geo` and `speed`, and `effort` is itself an object. The `execution_identity` field is an object as well:

```json
{
  "execution_identity": {
    "type": "service_account"
  },
  "model": {
    "id": "claude-opus-5-5",
    "effort": {
      "type": "low"
    },
    "inference_geo": "inference_geo",
    "speed": "standard"
  }
}
```

Omar fixes the report by reading `model.id` for the model name, `claude-opus-5-5` in this example, and `model.effort.type` for the effort value.